Claude Tag lets a team work with Claude inside the channels of its workspace. Most tasks begin when a person tags Claude in a thread and says what they want. Claude then reads what it needs, meaning the messages and files in that channel and any tools the team has connected. It does the task, posts the result in the same thread and tags the person back. From there the person can read the result, reply with a change, or hand the thread to a teammate.